A solo designer at a startup spends Monday critiquing mockups, Tuesday checking accessibility, Wednesday sorting interview notes and Thursday writing specs for engineers. He has been keeping a text file of long prompts, one per chore, and pasting them into Claude whenever he switches tasks.

The Design plugin for Claude Cowork covers that spread of work. It is meant to accelerate design workflows in six areas: critique, design system management, UX writing, accessibility audits, research synthesis and dev handoff, from early exploration to pixel-perfect specs. He adds the plugin in Claude Cowork and gets its commands, which include `/design-system` for auditing, documenting or extending a design system and `/ux-copy` for writing or reviewing interface text. Where an admin manages plugins for the organization, the Design plugin may not be available yet.